`source_type` is a field on every Claude Enterprise group returned by the Admin API, and it records where the group came from. The value `direct` marks a group created in claude.ai. The value `scim` marks a group provisioned by the organization's identity provider. Groups are the resource that connects members to custom roles, served under `/v1/organizations/rbac_groups`.